**I disabled our workspace key, but API calls still work. Why?**

*Someone disabled the customer-managed key on our Claude Platform workspace twenty minutes ago. I expected instant failures, yet requests succeed. Does that mean the key doesn't matter?*

The key matters, and you are inside a delay window. On Claude Platform (the Claude API, set up in the Claude Console), when a customer-managed encryption key is revoked or disabled after it has taken effect, requests can keep succeeding for up to an hour. After that, requests to the workspace fail. An hour is the upper bound, so failures may begin sooner. Treat the current successes as temporary and start recovery now if the change was accidental. This is relevant to anyone planning keys for Enterprise Frontier Safeguards, which is in beta.